An engineer at a market-research firm looks at her agent's long transcripts and assumes that pruning the context as the run proceeds must lower the bill. She pencils the saving into next quarter's budget before trying it.

On Claude Platform, the feature she has in mind is context editing, one of the token-hygiene levers. Token hygiene as a group lowers what a workload pays without lowering output quality, but context editing carries a caveat. In Anthropic's measurements, it cost more than it saved on the short run and changed nothing on the long run.

The saving is therefore something to test. She should run the research agent with and without context editing on her own tasks and compare cost per completed task. If prompt caching is not yet on, it comes first, since it was usually the largest lever Anthropic measured.